One long-running session has been suggesting prompt edits for a Claude-powered knitting pattern helper all week. Then it dies. The developer still has a tidy table of scores, but a replacement session has no idea why round four shortened the yarn-weight instructions or which failures prompted it.

In eval hill-climbing (`/claude-api hillclimb`), the role that studies failures and suggests changes is the proposer, also called the analyzer. When it runs as its own long-lived session, scores alone cannot restart the loop. Its working artifacts belong under the flow directory, where the loop keeps its files. Those artifacts are the traces and scores it was handed, plus its rationale for each change. With them saved, an interrupted loop can reconstruct the proposer itself and carry on with the reasoning behind earlier rounds intact.